**Claude Platform on AWS as a provider for Claude Desktop on 3P**

Claude Platform on AWS is the Claude API in a form that Anthropic operates and that is billed through the customer's AWS account. Claude Desktop on 3P, the deployment of Claude Desktop that uses an inference provider configured by the organization, can use it as that provider. The organization must have a Claude Platform on AWS workspace, and Claude Desktop on 3P connects to that workspace. Each device needs Claude Desktop 19.9903.0 or later.